The `k12-lesson-plan-creation` skill in anthropics/k12-teacher-skills tells Claude to ask for any inputs the teacher has not already provided before it generates a social studies lesson. The list has five items: grade band (K–2, 3–5, 6–8 or 9–12), topic or era, a compelling question (optional), a specific standard or focus skill such as "causation" or "sourcing" (optional), and the state. The state is required, and Claude is to ask for it when it is neither named nor inferrable.